# The errors stopped, but the bill grew

Output token counts climb and the prompt cache stops matching partway through the history after a team silences a thinking block error on `claude-sonnet-5-6`. Claude can spend extra output working out reasoning that was discarded, and the cache is invalid from the first discarded block on. If their code modifies something on each turn, the loss and the extra spend recur each turn. Evals on the team's own workload should come before relying on the setting responsible: `thinking.block_binding.prefix_mismatch_behavior: "drop_block"`, sent with the beta header `thinking-binding-controls-2026-08-01`.